**My log shows `session.status_idle` right after the agent's last message. Did the session stall or time out?**

Neither. In Claude Managed Agents (beta), `session.status_idle` is the event an agent emits when it has nothing more to do. A session is a running agent instance, and going idle is the fifth and final stage of handling a user event. Before it, the platform provisions the sandbox, runs the agent loop, runs tools, and streams events to your application. Seeing it after the last message is the expected order. With the Python SDK, use it as the cue to stop reading the stream for an existing `session`:

```python
with client.beta.sessions.events.stream(session.id) as stream:
    # send the user event here, after the stream opens
    for event in stream:
        if event.type == "session.status_idle":
            print("Agent finished.")
            break
```